An email update for a member of a Claude Enterprise organization with SCIM provisioning, which syncs membership from the identity provider, creates a new member record. The member with the old email is removed from the organization, and a new member with the new email is created. Admins should keep this risk in mind before they trigger a manual resync.